**Shared memory in a multi-agent sales workflow**

A fleet of single-purpose agents can pool what its members learn by reading and writing one common store. Shahboz Ibragimov's Nakama fleet, described in an Anthropic article of October 2026, does this with a memory store on Claude Managed Agents. Every agent in the fleet reads and writes that store, which serves as the shared knowledge base.

Two kinds of material go into it. The agents compare the drafts they wrote with the emails Ibragimov sent and save each difference as a note on how he would phrase it. They also keep new information that they find in internal docs and official websites while researching an answer.

Three agents write customer-facing drafts from this knowledge base. Sabaki ("handling") triages the leads assigned to him: it qualifies a lead, places it in a category by pre-set criteria, and takes the step defined for that category, such as drafting a reply that points to self-serve or crafting a customized first email. It updates the lead record in Salesforce and drafts the first-touch email. Henji ("reply") checks his inbox hourly for customer messages that need a response and drafts an answer in Japanese or English according to the thread, for him to review, edit and send. Nokori ("what remains") works at the end of the day, going through his calendar and the attached meeting transcripts to summarize each meeting and draft follow-ups. Another agent, Shoudan ("opportunity"), turns recent customer interactions into Salesforce updates so that opportunity records need no manual data entry.

Because the store is common, a correction made in one place reaches the other drafting agents. In Ibragimov's words, "I fix a phrasing once in Henji's drafts, and Sabaki and Nokori stop making the same mistake."